**Q: Claude Enterprise, BAA accepted. Are connectors, "Ask Your Org," the Chrome feature and Skills included?**

None of the four is covered. For MCPs/Connectors (MCP is the Model Context Protocol), Enterprise Search (also called "Ask Your Org") and Claude in Chrome, the third-party data flows are not covered by Anthropic's Business Associate Agreement (BAA). Skills are available in Claude Enterprise but are not covered under the BAA either. These integrations sit apart from core chat features such as Chat, Voice, Web search and Research, which are eligible once the Primary Owner has activated HIPAA compliance in organization settings under "Data and privacy" and accepted the BAA.